**Q: We're building a live chat feature with a lot of traffic and need quick replies. Which model should go in our Claude Messages API calls?**

Set the `model` body parameter to `claude-haiku-5-5`, which Anthropic describes as the fastest model for high-volume, real-time tasks.

```json
{
  "model": "claude-haiku-5-5",
  "max_tokens": 1024,
  "messages": [{"role": "user", "content": "Hello, Claude"}]
}
```

If existing code names another Haiku model, `POST /v1/messages` also accepts `claude-haiku-4-5` and `claude-haiku-4-5-20251001`. The description as the fastest model for high-volume, real-time work belongs to `claude-haiku-5-5`.